Some incoming legal correspondence never turns into a tracked matter, and each item moves through steps of its own: it is read, it is triaged, a decision is made, and then it is either answered or escalated to a matter. That separate workflow explains why the Litigation Counsel Plugin (litigation-legal) in Anthropic's GitHub repository anthropics/claude-for-legal does not file these items with the tracked portfolio in `matters/` or with outbound demands in `demand-letters/`, and gives them a dedicated folder, `inbound/`.